The failure class field on a failed attempt in a Claude app eval takes one of four values:

- refusal
- harness-or-serving error
- timeout
- genuine failure

The runner records a class for every attempt that fails. It does so because zeros with different causes are indistinguishable in the score column, yet each cause needs different handling.